A supervising attorney knows that one client wants all mail sent to a PO box, and that a scope question on the case is unresolved. He needs the next student to see this before calling anyone, and to know how to spend week one.

Two sections of the `/semester-handoff` memo template in Anthropic's legal-clinic plugin (anthropics/claude-for-legal) serve him. "Professor's flags for incoming student" is added by professor review before the memo goes to the incoming student, and it holds his flags or the word "none". "First-week priorities for incoming student" is a numbered list with three kinds of item. The first is a specific action, such as calling the client within 48 hours of taking the case. The second is deadline-driven, such as revising and filing an answer to an eviction complaint. The third closes a knowledge gap, such as reading the outgoing student's memo before a status conference.